Kenji pasted his token into the `Authorization` value while adding a remote MCP (Model Context Protocol) server to Claude as a custom connector, and the server keeps rejecting the requests. The server's documentation shows `Authorization: Bearer YOUR_TOKEN`.

Under **Request headers** in the **Add custom connector** dialog, Claude sends the value exactly as entered and adds no authentication scheme or other prefix.

| Entered | Claude sends |
| - | - |
| `Bearer your-token` | `Authorization: Bearer your-token` |
| `your-token` | `Authorization: your-token` |

Most servers that use bearer tokens reject a value without the scheme, so Kenji needs `Bearer `, including the space, followed by his token. Request headers can't be edited after a connector is added, so he removes the connector and adds it again with the full value. Dialogs that show **Send as** differ: there, **Authorization: Bearer** adds the scheme and takes the key alone.